`verification_program_application_created` is the Compliance API activity type for an organization applying to a verification program. It is returned in the `data` array of `GET /v1/compliance/activities` as a `VerificationProgramApplicationCreated` object. The string field `program_slug` tells which verification program the organization applied to. Alongside it are `actor` and the optional fields `id`, `created_at`, `organization_id` and `organization_uuid`.